**Runners can't read the head coach's notes**

A marathon-training app has an agent draft weekly plans and consult `claude-opus-5-6` along the way. The developer hoped to show that guidance to runners, but every delivery looks like this:

```json
[{"type": "redacted"}]
```

This is the advisor model's policy in Claude Managed Agents (beta). An advisor is the model that a session's primary thread consults mid-turn. Claude Opus 5.6 returns redacted results, so every client surface gets the placeholder, while the agent still reads the full advice server-side.

For readable text on the event stream, set the `advisor` model to one that returns plaintext, such as Claude Opus 4.8. Check the advisor tool's model compatibility table first, because some agent models pair only with redacted-result advisors. Even with a plaintext advisor, its thinking is never surfaced. Amazon Bedrock doesn't offer advisor models.